Attaching the customer's bucket and turning off Anthropic Human Review belong together in one Claude Admin API request, sent with a credential that is able to attach storage. The target is a linked workspace, meaning one already tied to a customer's user profile, and it must not be on Legacy zero data retention (Legacy ZDR). That combined request is the bucket step of turning on Enterprise Frontier Safeguards (EFS) there.